**Keeping data private, checking answers and delegating workflows**

How can a scientist get AI help with an analysis while the sensitive data stays unshared? How can a request be made so that the answer arrives with its code, assumptions and sources visible for checking? And once an entire workflow is handed off, how is the result tested for trustworthiness? These three questions match the skills taught in AI Fluency for Scientists, a beta course on Claude Academy.